To learn precisely how many tokens a memory-curation job consumed in Claude Managed Agents, look at the job's own resource. Such a job, called a dream (research preview), is charged at standard API token rates for its selected model, and it carries the exact totals behind that charge. The counts update while the dream is `running` and can keep changing for a few seconds after a cancellation. They are found in the field named `usage`, or `Usage` when working in C# or Go.